**`injectHosts` replaces the default**

On an AWS access key ID's `sandbox.credentials.envVars` entry in Claude Code, the `injectHosts` list does not add to the default set of hosts. It replaces that default, which is every allowed host. Anyone who creates the list for Bash sandboxing, for instance to allow STS or IAM calls beyond `GetCallerIdentity`, should also put in the other hosts the access key needs, such as `*.amazonaws.com`.